While building a travel-booking client on the Model Context Protocol (MCP), Sofia notices that some replies are not failures yet contain no finished answer. Her code displays them as final, and users see a booking step that went nowhere.

She should check the `resultType` field, which MCP 2026-07-28 servers put on every result so that clients know how to parse it. When its value is `"input_required"`, the request needs additional input. The result then contains an `InputRequiredResult` object, which holds instructions for the client to provide that input.

The order of steps matters. Sofia's client first recognizes `"input_required"`, then reads the `InputRequiredResult`, provides the input as instructed, and only afterwards retries the original request. A result marked `"complete"` is the one that contains the final content and can be shown as the answer.